After saving her bucket choice, the developer of a hardware store's paint-matching helper keeps reloading the settings page, looking for evidence that the choice is live. The evidence is in Amazon S3.

Her workspace uses Enterprise Frontier Safeguards (EFS), in beta on Claude Platform on AWS. Its **Sealed Safety Data storage** setting chooses where Anthropic sends Sealed Safety Data: prompts, responses and model reasoning, encrypted in Anthropic's format and unreadable by her team. To check it, she sends test requests with no sensitive data, such as "Which primer suits brick?", and watches the selected bucket. New objects under `slab/` or `safeguards-data/slab/` appear once the selection has taken effect, and real traffic waits another 10 minutes.

The test fails as proof when another workspace already sends data to the same bucket. In that case she asks her Anthropic account team before sending real traffic.